**Why is there no `sessions.resources.create` in the Claude Managed Agents SDK? Agents and sessions both use `create`.**

Session resources use the verb `add`. To attach a resource to a session in the Managed Agents beta, call `client.beta.sessions.resources.add` in Python or TypeScript. The other methods on that path are `retrieve`, `update`, `list` and `delete`.

Go follows suit with `client.Beta.Sessions.Resources.Add`, so the usual Go name `New` doesn't apply here either. Its remaining methods are `Get`, `Update`, `List` and `Delete`.

Removal also differs from the parent session. A session supports both `delete` and `archive`, while a session resource has no archive method and is removed with `delete`.